A Python developer who wants an MCP (Model Context Protocol) tool's description and inputSchema produced from the function signature and docstring can get that from the official MCP Python SDK. The same SDK component validates input through Pydantic model integration and lets a tool be registered by putting the `@mcp.tool` decorator on a function. According to the Python guide in Anthropic's mcp-builder skill, all three features come from FastMCP, the SDK's high-level framework for building MCP servers.